Some browser automation setups can handle just one action per round trip, while a turn from Claude's browser use tool may contain several, such as a click, typed text and a key press. The Claude API can cap each turn at a single member call, so those three steps would be spread across separate turns and need extra round trips. To get that behavior with `browser_toolset_20260801`, set `disable_parallel_tool_use` to `true` inside the request's `tool_choice`.